**Q: We're filling in "Known Potential Risks" using the FDA template from Anthropic's clinical-trial-protocol skill. My colleague says it only wants physical side effects. Is she right?**

She isn't. Section 2.3.1 Known Potential Risks of that template, found in the anthropics/healthcare repository, asks for any physical, psychological, social, legal, economic or other risks to participants that the Principal Investigator (PI) foresees from taking part in the study. Both immediate risks and long-range risks have to be addressed. There is also a third item: if a risk is related to a procedure proposed in the protocol, the section should describe the alternative procedures that were considered and explain why they are not included.